Kwame, a data analyst new to Claude Code, types a model's name the way he would say it aloud, spaces included: `/model Sonnet 5`. Claude Code answers with the `Model '...' not found` message.

With `/model <name>`, a name that can't be a model ID at all, such as one containing spaces, gets the same "not found" message as a model whose existence Claude Code couldn't confirm. Kwame needs an alias or an ID rather than a display name, and running `/model` with no argument lets him pick from the models available to his account.

A colleague whose team uses a provider with provider-specific model IDs sometimes sees an extra line. On such providers the message may add a `Try '...' instead` suggestion, which names that provider's ID for a fallback model. The suggestion isn't guaranteed to appear.